# Help desk questions: Claude Desktop SSH remote sessions

The first three answers concern devices with `sshHostProgramsPreinstalled` on, where administrators preinstall Claude's programs on the host.

**How do we learn which versions to install after `Ask your admin to set up Claude on <host>`?**
Have the user choose **View details** and **Copy details** and send the text. A range may be given for Claude Code, and any version within it works. When no version is named, request `ssh.log` from the device's logs directory, which identifies every missing file.

**Where is the reason behind `Claude is installed on this host but didn’t pass its startup check.`?**
That sentence belongs to the card `Ask your admin to check Claude’s installation on <host>`. The same `ssh.log` records the path and the reason. Next, run the install steps' **Check the result** commands as the SSH user.

**Why does a Linux host produce `Your organization allows SSH sessions only on Linux hosts it has set up for Claude.`?**
The usual remedy is a Linux host with the programs preinstalled. On a host that is already Linux, replace PowerShell as the SSH user's login shell.

**Why does the first message pause at `Setting up your MCP servers on <host>…`?**
Claude Desktop 4.4212.0 or later, using the device's OpenSSH client, can wait as long as ten seconds for local servers from **Settings > Developer**. After `This message went without your MCP servers. If you need them, send it again once they're connected.`, the user resends only when Claude's response is complete.

**Can a slow MCP server miss the first message?**
Yes. In 20.10192.0 or later, one that takes over about five seconds to start can be left out of a new session's first message, and its tools are usable later once it connects. Earlier versions, and setups with tool search off, wait up to about 30 seconds.